**Question:** Surely only the top-level agent's model matters when I attach a spend cap to a new Managed Agents session? That one has public pricing.

**Answer:** The check reaches further than that. A session budget in Claude Managed Agents (beta) can only track consumption the platform can price, so creating a budgeted session fails with a 400 error if a model without a public list price is used in any of three places:

- the session's own agent
- any agent in the `predefined_agents` list of `subagents` or `workflows`
- the advisor set in the agent's multiagent configuration

The error message states that no list price is available for the model. When your main agent's model is priced and the create still fails this way, inspect the predefined agents and the advisor.